**Is it fine to let every stage of my Claude API latency search finish and write the report in one sitting at the end?**

It isn't, because the order of writing is part of the method. A measured latency search weighs many speed changes on an eval in stages, and two things are recorded at fixed moments. The decision rules and the plan go into the report file before the first comparison. After that, each stage's results are written down before you read the results of the next stage. The purpose is to make sure no rule gets chosen after its result has been seen. A report assembled at the end, with every number already in view, can't give that assurance.